For a freight broker's operations console, a developer wants one panel that displays a single page of bulk Claude jobs and records where that page stops. Her first draft loops over everything, slices off the first entries and keeps a home-made counter as a position marker.

The page object in the Anthropic Python SDK already carries both things. After a `list()` call, `first_page.data` contains the items of the current page only, and `first_page.last_id` is the cursor, the marker for the position in the listing. With the Message Batches API, which runs her jobs asynchronously:

```python
first_page = client.messages.batches.list(limit=20)
rows = [(b.id, b.processing_status) for b in first_page.data]
cursor = first_page.last_id
```

Because `.data` covers one page, it is the wrong place to look for the full set. Iterating the `list()` return value directly auto-paginates across all pages.